`enterprise-devops`, the advanced Claude Code plugin example in the plugin-structure skill of Anthropic's plugin-dev plugin, bundles three custom MCP servers. The Kubernetes server handles cluster operations, the Terraform server handles infrastructure provisioning, and the GitHub Actions server handles CI/CD automation. In the plugin's directory tree they sit under `servers/` as `kubernetes-mcp/`, `terraform-mcp/` and `github-actions-mcp/`.